Sharing dictation recordings is an option for Claude users on the Free, Pro, Max, and Ultra plans. Dictation is the feature for speaking prompts in Claude for iOS and Android, and shared recordings help Anthropic improve both dictation and voice mode, Claude's spoken conversation feature. Sharing is the user's choice; the default is deletion of the audio after conversion to text.